**An empty cost report with no export behind it**

An empty `data` array from the legacy Claude Enterprise Get Per-User Cost endpoint does not always mean that nobody spent anything. Responses to `GET /v1/organizations/analytics/user_cost_report` are served from an export, and a requested range may not yet be covered by any export at all. In that situation the rows are empty and the export timestamp is null. That timestamp, in RFC 3339 format when an export exists, is the top-level field `data_refreshed_at`.